Claude Code writes its debug log to `~/.claude/debug/<session-id>.txt` by default. There are two ways to send it elsewhere. The `--debug-file` flag turns on debug mode and chooses the file in a single step. The environment variable `CLAUDE_CODE_DEBUG_LOGS_DIR` overrides the log file path too, but it depends on debug mode being enabled by other means: `--debug`, `/debug`, or the `DEBUG` environment variable.

```powershell
$env:CLAUDE_CODE_DEBUG_LOGS_DIR = "C:\logs\claude-debug.txt"
claude --debug
```